Access to the HTTP layer of a Claude API reply takes one extra word in the call chain of the Anthropic C# SDK. A normal request reads `client.Messages.Create(...)`. The variant that exposes the HTTP response takes the same kind of parameters object and holds its result in a `using var` declaration. The word added right after `client` is `WithRawResponse`.

```csharp
using var response = await client.WithRawResponse.Messages.Create(new MessageCreateParams
{
    Model = "claude-opus-5-6",
    MaxTokens = 1024,
    Messages = [new UserMessageParam { Content = "Name three primary colors." }],
});
```